An app that sets up and runs Zoom webinars draws on several APIs. Create a webinar, Update a webinar, Update webinar status and Delete a webinar handle the event. Create a webinar template and Create webinar's invite links produce templates and links. Update a live stream, Update live stream status and Delete a live webinar message cover the live side. According to the partner-built Zoom plugin's classic OAuth scopes reference in knowledge-work-plugins, each of these falls under `webinar:write` and under `webinar:write:admin`.